# Case analysis: an expensive day with Claude Code on API billing

**Situation.** A developer signed in to Claude Code with an API key kept one session open all day. With that sign-in there is no usage cap and the account is charged for what it uses. In the evening he ran `/cost`, which shows the session's token and dollar usage, and the figure was well above what he expected.

**Main cause: the session was never cleared.** Very long, uncleared sessions explain nearly all unexpectedly high numbers, because every earlier message is resent on each turn. He had worked through three unrelated problems in one conversation.

**Second cause: a pasted build log.** The complete log went into a prompt in the morning. A build log should be saved to disk and mentioned by path, and any excerpt that is pasted should be trimmed to the relevant 20 or 30 lines.

**Third cause: no plan.** He asked for a large change directly and got a wrong 400-line diff, which he reverted and had regenerated. That sequence costs thousands of tokens two times over, plus the turns of explanation. A plan would have cost a few hundred.

**What to do about a filling context window.** The context window, the maximum text the model can consider at once, is distinct from any usage limit, and it fills under API billing too. In the middle of a task, `/compact` condenses the history into a summary so work can continue. When the older history has no further use, `/clear` starts a new conversation while project memory stays. `/clear` is irreversible.